Models that Anthropic released ahead of the Claude 4.6 generation record their snapshot in the ID itself. After the name and the two version numbers come eight more digits, in year, month and day order, and `claude-haiku-4-5-20251001` for Claude Haiku 4.5 on the Claude API shows the result. This is the dated model ID format, `claude-{name}-{major}-{minor}-{YYYYMMDD}`. It does not extend to newer releases, so a developer should not append a date to an ID such as `claude-sonnet-4-6`, which belongs to the 4.6 generation and is complete without one.